**Grep and Glob speed on Windows in Claude Code**

Grep and Glob, two search tools in Claude Code, became faster on Windows in version 2.1.352 because Claude Code reuses one search process for them. The improvement includes sessions on Bedrock, Vertex and Foundry. To opt out, set the variable below and have `rg` on `PATH`.

```
USE_BUILTIN_RIPGREP=0
```